**Identifying practice areas and deal context in Corporate Legal**

To identify which practice areas apply, for example M&A (mergers and acquisitions), Board & Secretary, Public Company or Entity Management, the Corporate Legal plugin uses a modular interview. The house version of that interview involves a request list plus a prior memo, while the `--new-deal` flag switches it to collecting context specific to a deal. The plugin's Claude marketplace listing names this component cold-start-interview.